Nadia manages several hundred developers and asks whether any company has put Claude's coding agent in front of a group that large.

Behavox, a compliance and security company, is one example. It was an early customer of Claude for Enterprise bundled with Claude Code, Anthropic's coding agent. In Anthropic's announcement of August 20, 2025, Artem Pikulin, Senior Manager of Machine Learning Operations at Behavox, said: “Since bundling Claude for Enterprise with Claude Code, we’ve rolled it out to hundreds of developers, and it has quickly become our go-to pair programmer.” He added: “Its coding assistance consistently outperforms other agents, delivering superior results and value every day.” Nadia should read the comparison with other agents as Pikulin's own assessment as a customer.